Sofia has finished replacing every placeholder in her Model Context Protocol (MCP) working group's charter, the file that records the group's mission, scope, leadership, membership and operations. She rarely contributes to the `modelcontextprotocol/modelcontextprotocol` repository, and she is unsure whether anything has to be run locally before her changes leave her laptop.

One command comes first. The MCP charter submission process has the author run `npm run prep` after filling in the charter file, and push afterwards:

```
npm run prep
git push
```

With the changes pushed, Sofia opens a pull request. It adds the charter file, a navigation entry under Working Groups in `docs/docs.json`, and a line under the "Current groups" list. An interest group follows the same sequence, with its navigation entry under Interest Groups.